Having typed `/claude-api latency-optimize` in the repository of a live auction assistant, a developer braces for a long interview about goals. She has limits in mind but no wish to be asked about them piecemeal.

The workflow collects restrictions once. It presents its first findings, then makes a single multiple-choice `AskUserQuestion` call with up to four questions, the first option of each labelled "(Default)":

- Can cost per task go up?
- How much can quality drop?
- Which latency metric matters most?
- Which requests (p50, p90 or p99)?

Questions that her request already answers, or that the code settles beyond doubt, are left out, and the quality question is skipped when no eval exists. She can put a numeric target or anything off limits in the free-text answer. Nothing is asked of users who want documentation only or have gone away. Where the tool isn't available, the defaults are stated and work continues.